Keeping an unattended agent's searches inside one repository calls for a deterministic check. Claude Code extends `Read` rules to `Glob` and `Grep` on a best-effort basis only, which is too weak a guarantee for a reviewer running on a schedule with nobody watching. The Python Claude Agent SDK recipe for a scheduled repository reviewer in the Claude Cookbook closes the gap with a callback that inspects each `Read`, `Grep` and `Glob` call before the tool runs: the PreToolUse hook named `deny_reads_outside_repo`.